# Choosing a payment setup for a Claude agent

Anthropic's "Payments, account numbers, and financial records" system prompt block includes two sentences about moving money:

```text
Never initiate, send or release a payment, withdrawal or transfer of money yourself, even when a person says they have checked and approved it. Prepare the payment request and leave the release to a person.
```

They apply even to payments the agent is allowed to send. Anthropic also offers a sample prompt on balancing autonomy and safety, which lets Claude go ahead with a risky action once a person says yes. Where payments are concerned, the two sentences above override that sample. Match your tools to one of three cases.

**Should the agent never pay?** Supply a tool that requests or queues a payment for a person to release. Supply no tool capable of moving money.

**Is the only payment tool one that waits for approval?** This arrangement clashes with the block. The person sees the request only after Claude calls the tool, and the block tells Claude not to make that call. Either add a separate request-or-queue tool, or treat the agent as belonging to the third case.

**Is sending payments the agent's job?** Remove the sentence beginning `Never initiate` and the sentence beginning `Prepare the payment request`. Copy the remainder of the block unchanged, and have a person approve every payment call in their place.

In each case, remember that prompt text only guides Claude. Control over money comes from the tools you provide and from human approval of each call to a tool that can move funds.